The numbers 26 and 35 define the Android baseline for a React Native app that uses the Zoom Meeting SDK: the first is the minimum, written `minSdkVersion = 26`, and the second is the target, written `targetSdkVersion = 35`. These values, taken from the docs, appear in the React Native setup guide of the partner-built Zoom plugin's Meeting SDK skill (anthropics/knowledge-work-plugins) and concern the wrapper `@zoom/meetingsdk-react-native`.